To decide which of Claude's pull request findings need attention before a merge, look at the marker on each one. A bug that should be fixed before merging gets 🔴 and the label Important. A small issue that is still worth fixing gets 🟡 and is called a Nit. A bug that the codebase had before the pull request gets 🟣, labeled Pre-existing. These are the three severity levels used by Code Review, the managed service that reviews GitHub pull requests.